**Setting `server.resources.limits.memory` to `4Gi`**

`server.resources.limits.memory` set to `4Gi` keeps the old limits on memory and session size when you upgrade self-hosted Claude Managed Agents to 0.20.0 on Kubernetes. It's a chart value, so it goes outside `server.config`. The setting matters where a quota or policy caps memory. The other choice is to allow 6 GiB for each server, and with neither change the server doesn't start.